A code-migration service deletes its record of a job as soon as a failure is reported. A further event then arrives for the same job, and the log fills with "unknown job" warnings. A sibling bug pages the on-call engineer twice for one failure.

Both come from the order of events for dynamic workflow runs in Claude Managed Agents (beta), the many-piece jobs an agent starts inside a multiagent session. A run that ends with `result.type: "error"` sends two events. `workflow_run.error` comes first, and `workflow_run.status_ended` follows, with the same error in `result.error`.

The client keeps tracking the run until `workflow_run.status_ended` arrives, since that is always the run's last status event. On `workflow_run.error` it notes the error against the `workflow_run_id`; cleanup waits for `status_ended`. Alerting once per `workflow_run_id` removes the duplicate page.